**Import from Claude for Government Web finished. How do I know what came over, and where is it?**

At the end of the import, the Claude Desktop dialog reports what it brought over from Claude for Government Web (the web app). Read that report, then click **Done**.

Your imported content lands in two places. Conversations appear in the Claude Desktop sidebar, and projects appear under **Projects**. If a project seems to be absent, check whether someone else shared it with you, because the import copies only projects you created. For anything else that is missing, ask your administrator.